To learn what authority a Core Maintainer or Lead Maintainer holds relative to other roles in the Model Context Protocol (MCP) project, read the Governance document. To learn what a Working Group Member, a Working Group Lead or an Interest Group Facilitator is, read Working Groups and Interest Groups. Neither question is answered by the MCP Contributor Ladder, which points to those two documents for authority and for group-level roles.